**`client.Beta.Messages.CountTokens`**

`client.Beta.Messages.CountTokens` is the beta token-counting method in Anthropic's Go SDK. It takes a `context.Context` and a value of type `anthropic.BetaMessageCountTokensParams`, then sends POST /v1/messages/count_tokens. The method returns two values: a pointer to `anthropic.BetaMessageTokensCount` and an error. It sits beside `client.Beta.Messages.New` on the beta messages service.

```go
// params: anthropic.BetaMessageCountTokensParams
count, err := client.Beta.Messages.CountTokens(ctx, params)
// count is *anthropic.BetaMessageTokensCount
```